**How the inference provider shapes a self-hosted Claude Managed Agents server**

Self-hosted Claude Managed Agents runs on your own server, and access is requested through your Anthropic account team. The server sends its model calls to an inference provider, which the `inference.provider` setting names. It takes five values:

- `anthropic`, meaning the Claude API
- `bedrock`
- `vertex`
- `foundry`
- `gateway`, your own model gateway, which carries an additional `format` setting

Several features depend on this choice, and an unsupported feature does not always raise an error. For that reason, feature support should be reviewed before a provider is first chosen and again before any switch. Support can differ further by model and by region, so the provider's own documentation belongs in that review.

One group of capabilities needs no provider check. Custom tools, MCP tools and the tools that your workers run are available whichever of the five providers answers the model calls.

The web tools are narrower. After web tools are turned on, `web_search` is available with `anthropic`, `vertex`, `foundry` and a `gateway` that uses the `anthropic-messages` format. The `web_fetch` tool has the same list without `vertex`. A server on `bedrock` gets neither one.

Async tools follow a different boundary. They work with `anthropic`, `bedrock`, `vertex` and `foundry`. With `gateway`, or in AWS GovCloud, a session should be created without the `async_tools` field, which Java and PHP spell `asyncTools` and C# and Go spell `AsyncTools`. A gateway in the `anthropic-messages` format therefore supports both web tools while still lacking async tools, and `bedrock` outside AWS GovCloud shows the reverse pattern.